Kwame runs Claude Code inside an unprivileged Docker container on a Linux build machine. With the sandbox enabled, commands fail with `Can't mount proc on /newroot/proc`.

The Linux sandbox relies on bubblewrap to mount a fresh `/proc`, which doesn't work in an unprivileged container. The Claude Code setting `sandbox.enableWeakerNestedSandbox` works around that: when `true`, the inner sandbox bind-mounts the container's existing `/proc` instead.

```json
{
  "sandbox": {
    "enabled": true,
    "enableWeakerNestedSandbox": true
  }
}
```

The key is a Boolean, defaults to `false`, and applies to Linux and WSL2 only. It reduces security, because the existing `/proc` exposes process information that a fresh mount would hide. Kwame should turn it on only if the outer container already gives him the isolation he needs.